**Q: I typed `import "github.com/anthropics/anthropic-sdk-go"` from memory. A coworker says that's not the right path. Is it? And what name do I use for the package in my code?**

Your coworker is right: your line is missing the `/v2` suffix. The import path for the Anthropic SDK for Go, which connects Go programs to the Claude API, is `github.com/anthropics/anthropic-sdk-go/v2`:

```go
import (
	"github.com/anthropics/anthropic-sdk-go/v2" // imported as anthropic
)
```

Although the path ends in `v2`, the package name in your code is `anthropic`. That is why calls read `anthropic.NewClient(...)` and types read `anthropic.MessageNewParams`, with neither `v2` nor `anthropic-sdk-go` as the prefix.